For a translation bureau, one developer built a "dispatcher" agent. When a large document arrives, a script in its sandbox starts more sessions through the Claude API, stores a client's login for later use, and edits a shared glossary of terms.

The dispatcher runs on Claude Managed Agents (beta) in a cloud sandbox with `limited` networking and `api.anthropic.com` among its allowed hosts, so the Claude API restrictions for limited sandboxes matter here. They cover managing Managed Agents resources from sandbox code, for example:

* Creating or updating agents, sessions, environments, or deployments
* Saving vault credentials, like the stored login
* Changing memory stores with API calls, like the glossary edits

All three dispatcher jobs fall under these examples. The developer should move those calls out of the sandbox before December 14, 2026, even if they succeed now.